A developer who wants help building a RAG (retrieval-augmented generation) pipeline with the LlamaIndex data framework has a notebook for that purpose in the Claude Cookbooks. It sits in the folder that `anthropics/claude-cookbooks` devotes to Anthropic and LlamaIndex, `third_party/LlamaIndex`, and its file name is `Basic_RAG_With_LlamaIndex.ipynb`. A separate notebook there, `Multi_Document_Agents.ipynb`, handles the case of an efficient RAG pipeline for a large number of documents.